**Q: How does `version` work on a Claude Managed Agents agent? Zero-based? Does it tick up per session?**

It's one-based, and it follows changes to the agent, not the count of sessions. In Claude Managed Agents (beta), an agent is a reusable, versioned configuration, and the response to creating one shows `"version": 1`. From there, the number increments each time an update changes the agent. If you create an agent and later update it with a different system prompt, it moves to version 2, and another update that changes it produces version 3. Overriding fields such as `model` or `system` for a single session is a different operation, which leaves the agent itself unchanged.